# Run sheet for a five-minute MCP tunnel demo

Audience: colleagues who have not seen MCP tunnels on Claude Platform, a research preview feature. Setup: the Docker Compose quickstart, with its files already written.

**Minute 1: show what is missing.** Open `docker-compose.yaml` and point out that `mcp-proxy`, `cloudflared` and `hello-mcp` publish no ports. All three carry `restart: unless-stopped`. Tell the room that Claude is about to call the sample server with nothing listening on a public port.

**Minute 2: start the stack.**

```bash
docker compose up -d
docker compose logs mcp-proxy | grep "route configured"
docker compose logs cloudflared | grep "Registered tunnel connection"
```

The first filter should return one line, for the `echo` route. The second should return four. If either is blank, the containers may still be starting, so wait a few seconds and repeat the log commands. Presenters on PowerShell replace `grep` with `Select-String`.

**Minutes 3 and 4: build the session.** Go to `platform.claude.com/sessions` in the Claude Console and click **Create session**. In the **Agent** dropdown pick **Create new agent**, type a name, and leave the prefilled model as it is. Under **MCP servers**, click **MCP server**, choose the tunnel, and enter **Subdomain** `echo` and **Path** `mcp`. Select an environment. Rehearse this step beforehand, because a warning can appear saying that the environment blocks MCP servers. Someone may ask about **Connect** or **Needs vault** on the card. The sample server has no authentication, so those can be ignored.

**Minute 5: the call.** Click **Create session** and send:

> Use the hello tool to greet tunnel.

A tool call and then its result should appear, which shows the whole path working.